A company's complete profit and loss history has its own tab in a financial data pack. Net income sits at the end of the list, after the below-the-line items of D&A (depreciation and amortization), interest and taxes. Above those come EBITDA and Adjusted EBITDA, operating expenses detailed as S&M, R&D and G&A, gross profit with gross margin %, cost of goods sold or cost of revenue, and revenue broken down by segment or product line. In the datapack-builder skill of the anthropics/financial-services repository, this is Tab 2, Historical Financials (Income Statement).